Entries in `allowed_domains` or `blocked_domains`, the lists that admit or exclude sites for the Claude API web search tool, are bare domains. A path is optional and a scheme is left off, so `example.com` and `example.com/blog` both follow the format. Only one of the two lists may appear, and the API answers a request containing both with a 400 error.

```json
{
  "type": "web_search_20250305",
  "name": "web_search",
  "allowed_domains": ["example.com/blog", "trusteddomain.org"]
}
```